**Q: My product photos are sitting on my desktop. How does the canva-creator skill in Anthropic's small-business plugin get them into Canva?**

The skill's Canva Connect API reference describes a three-step upload for photos on the user's Desktop or file system. The first request initializes it, with the filename base64-encoded:

```
POST /asset-uploads
{ "name_base64": "<base64(filename)>", "types": ["image/jpeg"] }
```

The response contains a job ID and a presigned `upload_url`. The file itself goes to that URL:

```
PUT <upload_url>
Content-Type: image/jpeg
Body: <raw file bytes>
```

Finally, `GET /asset-uploads/{job_id}` is polled until `status == "success"`, and `asset.id` is captured. Files can be at most 100 MB, and the supported types are `image/jpeg`, `image/png` and `image/webp`. User asset upload needs a Pro, Teams or Enterprise account.